Claude API version `2026-10-21` is the one that the current release of the Anthropic Rust SDK sends. The SDK is the `anthropic` crate, an async library in beta that needs Rust 1.94.1 or later. Every request to the Claude API uses an API version, so a call such as `client.messages().create(params)` goes out under `2026-10-21`. This date-style value identifies the API version. The crate's own version number is a separate thing and follows SemVer as Cargo defines it.